**Size limit of `predefined_agents` in Claude Managed Agents**

`predefined_agents` lists the previously created agents that an agent can use, and it holds up to 20 unique agents. In the `multiagent` block of Claude Managed Agents (beta), the limit is counted for each list: `subagents.predefined_agents` can name 20, and `workflows.predefined_agents` can name 20 as well. The agent can call multiple copies of each subagent, within the session's thread limit. Both lists belong to the `multiagent_20261001` type, which is not available on Amazon Bedrock.